An internal IT help desk bot lets administrators pick which Claude model answers and on which platform it runs. To pass along outage notices mid-chat, the developer plans to try the newer method first, wait for a failure, and retry the old way.

The newer method is a mid-conversation system message in the Claude API: `{"role": "system", "content": "..."}` appended to `messages[]`, with no beta header. Support depends on two things, the model and the platform. Claude Sonnet 5.6 and Claude Haiku 5.5 support it, for example, while Claude Sonnet 5 does not.

The decision should be made up front from the model ID and the platform, not by catching an error. The bot looks up the configured pair before building the request. A supported pair gets the `role: "system"` message. For an unsupported pair, the notice goes in a user-turn `<system-reminder>` block, which caches the same way but can be forged through user-visible input.